**Reference Notes: Rhizome AI's Enterprise Country Data by Type of Material**

Rhizome AI can be added to Claude from its plugin page in the Claude Marketplace on claude.com. The listing claims that Rhizome answers any FDA, EMA or other health authority question with exhaustive research and exact, page-level citations. These notes sort the country data available to Enterprise accounts by type of material.

**Reviews.** Japan's PMDA data and South Korea's MFDS data both include reviews. China's NMPA/CDE data has product reviews and CDE acceptances.

**Guidance.** It is listed for PMDA, NMPA/CDE, MFDS, Brazil's ANVISA and Taiwan's TFDA/CDE. The Brazilian data adds clinical research guidance.

**Laws and rules.** China's data holds regulations and human genetic resources rules. South Korea's holds drug/biologic/device regulations, and Taiwan's holds drug/device laws. For Brazil, Rhizome lists legislation and CONEP resolutions.

**Clinical trials.** Japan's coverage includes jRCT/UMIN trials, China's clinical trials include ChiCTR, and South Korea's data also has clinical trials.

**Notices.** Announcements are listed for China and Taiwan, consultations for China, and notifications for South Korea. Taiwan's data also has drug safety communications and regulatory notices.

**Pharmacopoeia.** The Japanese Pharmacopoeia is part of the PMDA data.

Seven more authorities are named for Enterprise accounts: ANMAT in Argentina, CDSCO in India, SAHPRA in South Africa, the Saudi SFDA, TİTCK in Türkiye, Israel's MoH and the UAE's EDE.